`anthropic-workspace-id` is the header that identifies the workspace in the Claude Platform on AWS example for Create External Key, the beta Claude API endpoint `POST /v1/organizations/external_keys`. Its value is taken from the environment variable `ANTHROPIC_AWS_WORKSPACE_ID`. Only the AWS version of the curl command includes it; the versions for `api.anthropic.com` and for Google Cloud (Anthropic managed) are sent without this header.

```bash
-H "anthropic-workspace-id: $ANTHROPIC_AWS_WORKSPACE_ID"
```